**Q: I run our Claude Team workspace, and only some of our people write code. My understanding is that giving anyone Claude Code means moving everybody to the premium seat. Is that right?**

No, seats can be mixed. As Anthropic announced on August 20, 2025, admins on Claude Team and Enterprise plans have full flexibility to assign either standard or premium seats according to individual user requirements and organizational roles. Premium seats are the ones that give a user access to both Claude and Claude Code, Anthropic's coding agent, so that the user can work with Claude throughout the entire development lifecycle. An admin can therefore give premium seats to the people whose role calls for Claude Code and assign standard seats to the others.